**Steering the compaction summary from a script**

To influence how Claude Code summarizes a conversation during compaction, have a script print the instructions to standard output and exit 0 without blocking. Claude Code takes the printed text as guidance for the summary it is about to generate. The length limit is 10,000 characters per hook, and anything longer gets truncated at that point with a marker added. The hook event that treats stdout this way is PreCompact.